**Showing a source link under Claude's answer**

*We retrieve snippets from our docs site and want each cited claim to display where it came from. Do search results need a separate field on the request? We're a .NET shop.*

They go in the same `List<ContentBlockParam>` as the rest of the user message. The Claude API C# SDK models a search_result block as `SearchResultBlockParam`:

```csharp
new SearchResultBlockParam
{
    Source = "https://docs.example.com/api",
    Title = "API Reference",
    Content = [new() { Text = "Rate limit: 1000 requests per hour." }],
    Citations = new() { Enabled = true },
},
```

Citations of these blocks come back as `CitationsSearchResultLocation`, spelled with the plural `Citations`. It exposes `CitedText` and `Source`, which covers your display. In a switch on `citation.Value`:

```csharp
case CitationsSearchResultLocation s:
    Console.WriteLine($"{s.CitedText} ({s.Source})");
    break;
```